**Our support lead fixes bad memories through the Console. If we switch the environment to `self_hosted`, does she lose that, along with version history?**

She keeps both. Moving a Claude Managed Agents environment to `config.type: "self_hosted"` changes where tools execute, but the authoritative memory store stays on Anthropic's side. Viewing and editing in the Console, memory versions and redaction all behave as they do for cloud sessions.

The files under `/mnt/memory/` in your sandbox are a working copy that the SDK worker, `EnvironmentWorker` (Python, TypeScript or Go), downloads, syncs and deletes at session end. Because that sync runs on an interval, 15 s by default and after tool calls, a remote edit shows up on the sandbox's disk at the next reconciliation.